Progress updates fit an app that wants to display a status line while Claude moves from one tool call to the next, with reasoning kept off the screen. On Claude Platform they are the recommended option for that design. Interleaved thinking, by contrast, is the reasoning Claude does between tool calls so that it can adjust its plan to each result. Displaying it would put reasoning in front of users, which is the thing such an app wants to avoid.